`client.Organization.RateLimits` and `client.Organization.Workspaces.RateLimits` are the paths to the Rate Limits API, part of the Claude Admin API, in both the C# and Go SDKs from Anthropic. The first handles organization limits and the second handles workspace limits. Java and Rust reach the same two sets of endpoints through method calls:

```text
Java  client.organization().rateLimits()
      client.organization().workspaces().rateLimits()
Rust  client.organization().rate_limits()
      client.organization().workspaces().rate_limits()
```